**Tokens and the network path of a Claude Enterprise MCP tunnel**

An MCP tunnel in Claude Enterprise works with two tokens, the connect token and the setup token. Several network settings decide where those tokens are accepted from and whether a forward proxy can see them.

The first setting is the Claude IP allowlist. Where an organization has one, both kinds of token fall under it. An Owner or Primary Owner therefore adds the egress address of each cluster, host, or forward proxy that the tunnel uses.

The second is the scope of TLS interception at a forward proxy. A proxy that inspects every connection of the tunnel stack can read both tokens, and it can originate its own requests to your MCP servers. That choice also brings WebSocket requirements for the tunnel client's two hostnames, `elm.relay.anthropic.com` and `maple.relay.anthropic.com`. The alternative is to exempt the tunnel client (`tunnel-client`) by excluding those hostnames from interception. Such an exemption should match only the stack's egress addresses, so that inspection and Tenant Restrictions continue to apply to every other machine.

The third is header handling on an intercepting proxy:

| Header | Rule | When |
| --- | --- | --- |
| `Authorization` | Keep it out of the proxy's logs | Either choice |
| `anthropic-beta` | Pass unchanged in requests from the setup component (`setup`) to `api.anthropic.com` | Either choice |
| `Authorization` and `X-Relay-*` | Pass unchanged for the two relay hostnames | Inspecting all connections |

Under full inspection `Authorization` is subject to two rules at once: the proxy forwards it intact to the relay hostnames and does not log it.